**CLI flags for fetching only the latest idle event**

I'm debugging Claude Managed Agents from the CLI and don't want to scroll the whole event list. How do I pull just the event that explains the most recent idle? I'll port this to C# later.

**Answer:** List the session's events filtered to `session.status_idle`, in descending order, limited to one result. The CLI flags for Claude Managed Agents (beta) are:

```
--type session.status_idle --order desc --max-items 1
```

The underlying parameters are `types`, `order`, and `limit`. In C# and Go they are `Types`, `Order`, and `Limit`, while curl writes the first one as `types[]`. Filter on the event name `session.status_idle`, not the webhook name `session.status_idled`. The returned event's `stop_reason.type` tells you why the session went idle.